The Vertex clients in Anthropic's SDKs serve Claude Models on Google Cloud (Google managed), and each one replaces a client used for Claude Models on Google Cloud (Anthropic managed). During migration, swap them by language:

| Language | Anthropic managed (old) | Google managed (new) |
| --- | --- | --- |
| C# | `AnthropicGoogleCloudClient` | `AnthropicVertexClient` |
| Go | `googlecloud.NewClient()` | `vertex.WithGoogleAuth()` |
| Java | `GoogleCloudBackend` | `VertexBackend` |
| PHP | `Anthropic\GoogleCloud\Client` | `Anthropic\Vertex\Client` |
| Ruby | `Anthropic::GoogleCloudClient` | `Anthropic::VertexClient` |
| Rust | `google_cloud::Client` | `vertex::Client` |